**Frontmatter of the debug-zoom-integration skill**

debug-zoom-integration, a debugging skill in the partner-built Zoom plugin for Claude (GitHub repository anthropics/knowledge-work-plugins), is defined in a SKILL.md file. The frontmatter, the metadata block at the top of that file, sets the field `user-invocable` to `false`:

```yaml
---
name: debug-zoom-integration
description: Debug broken Zoom implementations quickly. Use when auth, webhooks, SDK joins, MCP transport, or real-time media workflows are failing and you need to isolate the layer before proposing a fix.
user-invocable: false
---
```